**Q: How does a Claude Messages API request look in C#? I've only seen the raw JSON version, with a role field and the model as a string.**

The Anthropic C# SDK expresses the request as a `MessageCreateParams` object that you pass to `client.Messages.Create` and await:

```csharp
using Anthropic;
using Anthropic.Models.Messages;

var client = new AnthropicClient();

var message = await client.Messages.Create(new MessageCreateParams
{
    Model = Model.ClaudeOpus5_6,
    MaxTokens = 1000,
    Messages =
    [
        new UserMessageParam
        {
            Content = "Suggest a name for a bakery.",
        },
    ],
});
```

Compared with the JSON body, `Model.ClaudeOpus5_6` stands in for the string `claude-opus-5-6`, and `MaxTokens` replaces `max_tokens`. The user turn is a `UserMessageParam` with only `Content` set, so this call has no role field to fill in. The reply's blocks are in `message.Content`.